**Q: I'd like my Zoom Video SDK bot on Linux to play its own audio into the session instead of using a real microphone. What do I have to implement?**

You implement a virtual microphone, a class deriving from `IZoomVideoSDKVirtualAudioMic`. The Video SDK Linux guide in the Zoom plugin for Claude shows four callbacks. `onMicInitialize` hands you an `IZoomVideoSDKAudioSender*`, which you store for later use. `onMicStartSend()` and `onMicStopSend()` are where you start and stop sending audio frames. `onMicUninitialized()` resets the stored sender to `nullptr`.

```cpp
class VirtualMic : public IZoomVideoSDKVirtualAudioMic {
public:
    virtual void onMicInitialize(IZoomVideoSDKAudioSender* sender) override {
        audio_sender_ = sender;  // Store for sending
    }
    virtual void onMicStartSend() override {
        // Start sending audio frames
    }
    virtual void onMicStopSend() override { /* Stop sending */ }
    virtual void onMicUninitialized() override { audio_sender_ = nullptr; }

private:
    IZoomVideoSDKAudioSender* audio_sender_ = nullptr;
};
```

Assign it to `session_context.virtualAudioMic` before joining the session.